**Offering workflow instructions from an MCP server**

Suppose the author of a Model Context Protocol (MCP) server wants clients to obtain instructions for a workflow, together with the files that back those instructions up. Clients need a way to find out what is offered, fetch the metadata, and then read the content, and the existing MCP Resources primitive handles that reading. The feature that provides this is the Skills extension (`io.modelcontextprotocol/skills`), for which host and SDK support is not yet complete.